**Connecting an MCP server that has no sign-in**

Some Model Context Protocol (MCP) servers accept requests without anyone signing in. For such a server, an administrator adding a connector in Claude for Government sets **Authentication** to **None**. Should the server turn out to request sign-in despite that choice, members using Claude Desktop are each able to sign in to it themselves.